Leaving out an option and leaving out the whole strategy produce different results for earlier thinking blocks on the Claude API. With no thinking edit in the request, each model follows its own default; Claude Haiku 5.5 and later, for instance, retain all prior thinking. Once the edit is present but lacks `keep`, every model gets `{type: "thinking_turns", value: 1}`. The edit in question is `clear_thinking_20251015`, from the context editing beta `context-management-2025-06-27`.